Halfway through a database refactor started in the desktop app, Darius wants to continue from his shell. His plan is to paste the whole conversation into a new terminal session by hand.

Pasting is unnecessary. Claude Code in the terminal can resume a Code session from either Claude Desktop on third-party (3P), the mode that runs on an organization's configured inference provider, or standard Claude Desktop, where users sign in to claude.ai. **Code** in both modes and the terminal keep their transcripts in the same folder, `~/.claude/`.

One consequence matters before he resumes: Claude Code then sends the earlier conversation to the provider that the terminal uses. If Darius began the session in 3P mode and his terminal is set up with a different provider, the earlier conversation goes to the terminal's provider. He should check which provider the terminal uses first.